**Q: Two ranked result lists, incompatible scores. Standard way to merge?**

Use Reciprocal Rank Fusion (RRF). It is the technique that the hybrid RAG pipeline in Claude Academy's course on Claude with Google Cloud's Vertex AI applies to merge output from vector search and BM25 keyword search, which score results on different systems.

RRF works from rank position instead of raw score. For each text chunk, you note where it placed in every list, for example first in vector search and second in BM25. Those positions are turned into one combined score per chunk, and the chunks are sorted by it. Since only positions feed the calculation, it doesn't matter that one method reports cosine similarity and the other reports BM25 relevance.